A meal-planning app stores its chat history in a database. After the developer began saving conversation summaries, reloaded chats failed with `messages.0.content.0.compaction.citations: Extra inputs are not permitted`. An earlier attempt to tidy the summary's wording had also produced a 400.

Both failures come from altering the block. On-demand compaction on the Claude API (beta header `compact-2026-09-04`) returns a `compaction` block with summary text in `content` and a `signature`, and it has to go back exactly as received. A changed `signature` or `content` gives 400 `compaction_signature_invalid` or `compaction_content_mismatch`. Fields the API never returned, such as `citations: null`, give the validation error above.

In the Python SDK he should use `client.beta.messages`. If he calls `client.messages` and serializes blocks himself, a plain `model_dump()` adds `citations: null` and `text: null`. He avoids that with either of these:

```python
block.to_dict()
block.model_dump(exclude_none=True)
```